Jeff Wang of Windsurf, the AI coding platform that uses Claude, reported a gain in suggestion acceptance in Anthropic's case study on the company. "Understanding the codebase and improving that technology over time led to a 38% improvement in how often developers accept our AI suggestions," he said. Wang tied the figure to Windsurf's codebase-understanding technology and its gradual refinement.